**Turning a plain `ant` request into a streamed one**

You already have a working `ant` CLI command that sends a message to Claude Opus 5.6, and now you want the response streamed. The model ID, the `--max-tokens` value and the `--message` argument can stay, and one flag is added:

```bash
ant messages create --stream --model claude-opus-5-6 --max-tokens 1024 --message '{role: user, content: "Hello"}'
```

That extra flag, `--stream`, is what makes `ant messages create` stream the Claude Messages API response.